Nadia teaches high school chemistry and has shuffled her fall units three times, never sure whether a move will leave students missing something they need. Claude can help her plan the course order. She attaches her syllabus to a chat and asks about the order of topics, for instance which ones students must learn before the later material makes sense. Claude draws a dependency graph directly in the chat as part of its answer. The graph shows which weeks are locked in place by real prerequisites and which she is free to rearrange. Those labels are Claude's reading, based on standard textbook orderings and prerequisite logic, so Nadia should check them against her own course before she moves a unit.